`Anthropic\Lib\Contracts\StructuredOutputModel` is the interface that a model class implements in the Claude PHP SDK for structured outputs, the feature that makes Claude's response match a JSON schema. The class also uses `Anthropic\Lib\Concerns\StructuredOutputModelTrait` inside its body. The two names come from different namespaces, `Contracts` and `Concerns`.

```php
use Anthropic\Lib\Concerns\StructuredOutputModelTrait;
use Anthropic\Lib\Contracts\StructuredOutputModel;

class Address implements StructuredOutputModel { use StructuredOutputModelTrait; public string $street; }
```

The SDK maps the typed properties to JSON Schema, so `$street` becomes a `"string"`. Because it is non-nullable, it is a required field.